Four months into running a podcast-guest research tool, a developer checks the Claude Console **Rate limits** page to see whether paying his bills has earned more capacity. The badge says **Custom tier**, exactly as it did on day one, and he assumes nothing has changed.

That badge tells him nothing either way. It reads **Custom tier** for every organization on Claude Platform on AWS, regardless of the usage tier it is actually on.

The underlying rule is that a new organization on Claude Platform on AWS starts on the Start tier. As it builds a history of paid AWS Marketplace invoices, it can move to a higher usage tier automatically, which raises both rate limits and the monthly spend cap. To judge his capacity, he can read the rate limits shown on the page rather than the badge.